**Finding which filter value was refused**

A developer builds a search form for an audit console, where staff pick activity types and type a start date. Some searches against Claude Platform's Compliance API come back as HTTP 400 `invalid_request_error`, and she has been removing filters one by one to find the culprit.

The error message already identifies it. When a query parameter's value fails validation, the message opens with the parameter name, adds the element's position if the parameter is an array, and then states the constraint that failed:

```text
activity_types[].0: Input is not one of the permitted values.
```

```text
created_at.gte: Input should be a valid datetime or date, invalid character in year
```

The first means the `activity_types[]` element at position 0 is not a supported activity type. The second means the `created_at.gte` value could not be parsed as a date or timestamp. She corrects the named parameter and resends.